**Field guide to permission verbs on Claude Models on Google Cloud (Anthropic managed)**

Google Cloud IAM permissions for this product have short names of the form `resource.verb`, as in `messages.create`. In total, 74 of them authorize 118 routes, although feature support decides whether a given route is available to your organization. Sorting by verb shows which predefined role (Claude Admin, Claude User, or Claude Viewer) a call needs.

**`list` reads a collection.** `models.list` authorizes `GET /v1/models`, `files.list` authorizes `GET /v1/files`, `skills.list` authorizes `GET /v1/skills`, and `messageBatches.list` authorizes `GET /v1/messages/batches`. Admin, User, and Viewer hold all four.

**`get` reads one resource.** It is the other read-only verb. `models.get` authorizes `GET /v1/models/{model_id}` for the same three roles. `skills.get` reaches further down the path: it covers `GET /v1/skills/{skill_id}`, `GET /v1/skills/{skill_id}/versions/{version}`, and `GET /v1/skills/{skill_id}/versions/{version}/content`. It also covers `GET /v1/skills/{skill_id}/versions`, a route that returns a listing but doesn't use `skills.list`.

**`create` adds a resource.** An upload with `POST /v1/files` needs `files.create`. A new skill needs `skills.create`.

**`update` changes one.** Skills have `skills.update`, which governs their versions.

**`delete` removes one.** `DELETE /v1/files/{file_id}` needs `files.delete`, and removing a whole skill needs `skills.delete`.

For files and skills, the `create`, `update`, and `delete` permissions named here are limited to `roles/claude.user` and `roles/claude.admin`. A script running under `roles/claude.viewer` can enumerate files and read skills, but it can't upload a file, delete one, or alter a skill. Counting the skill entries gives five permissions: two that Viewer shares and three that it lacks.